**Looking up a user from a Zoom User OAuth app**

A User OAuth app that requests a user from the Zoom REST API should call `/v2/users/me`, not `/v2/users/` followed by an email address. The request carries the user's token in the `Authorization` header:

```javascript
fetch('https://api.zoom.us/v2/users/me', {
  headers: { 'Authorization': `Bearer ${userToken}` }
});
```

If the app passes a `userId` in place of the `me` keyword, Zoom answers 404 Not Found with a message beginning "User does not exist:". That failure is Zoom error code 1001, as described in the common-errors reference of the partner-built Zoom plugin for Claude in Anthropic's knowledge-work-plugins repository.